Employees at an investment firm that adopts AI can pick up tasks they previously delegated to others or never found time to do, according to Anthropic. The company holds that reaching this point involves changing people and processes just as much as changing technology. Both points are made in Anthropic's guide for investment and trading firms, "The AI investment firm".